So that a business owner keeps control over when a campaign goes live, Claude does not publish social posts directly. Each one enters HubSpot as `SCHEDULED`, which leaves the owner free to edit or cancel it there, and the `PUBLISHED` status is never used. This rule is one of the approval gates of canva-creator, a campaign skill in the small-business plugin published by Anthropic.